**Q: "Citation-or-zero"? Saw it in the fraud-detection skill of `anthropics/healthcare`. What is it?**

That phrase names the rule enforced by the skill's citation gate, `scripts/gate.js`. The gate independently recomputes every number that a finding cites. A finding with no citation is dropped, and so is one whose cited value does not reproduce. Anthropic's skill, which screens Medicare and Medicaid claims and produces investigation referrals, states it this way: "Every allegation cites a public rule with a value the gate independently recomputes, or it is dropped." In the deterministic pipeline, the gate comes after the detectors run and before findings are rolled up and ranked.